**Q: I'm writing my first action for the email-agent demo in anthropics/claude-agent-sdk-demos. How do I change the stored UI state, and what if the lookup gives me nothing back?**

The handler follows a read, modify, save sequence through `context.uiState`. Fetch the state with `get`, substitute a default value if no state is returned, make the change, and write it back with `set`:

```typescript
const stateId = 'my_state';

let state = await context.uiState.get<MyState>(stateId);

if (!state) {
  state = { items: [], count: 0 };
}

state.items.push({
  id: `item_${Date.now()}`,
  name: params.name
});
state.count++;

await context.uiState.set(stateId, state);
```

`MyState` is the TypeScript interface for your data, with `items` and `count` here. The `if (!state)` branch covers the empty lookup. Both `get` and `set` are awaited.